**Which asset tools does Adobe for Claude list? Exact names, please.**

The Claude marketplace listing for Adobe for Claude, Adobe's plugin for Claude, includes fifteen tools whose names begin with `asset_`:

- `asset_add_file`
- `asset_add_file_check_status`
- `asset_copy_assets`
- `asset_create_folders`
- `asset_initialize_file_upload`
- `asset_finalize_file_upload`
- `asset_get_presigned_urls`
- `asset_inline_preview`
- `asset_preview_file`
- `asset_search`
- `asset_share_link`
- `asset_invite_collaborators`
- `asset_list_collaborators`
- `asset_license_and_download_stock`
- `asset_migrate_guest_storage`

Two of the names refer to file upload, two to previews, and two to collaborators. The listing also includes tools without the `asset_` prefix, such as `acrobat_proxy` and `animate_design`.